A developer parses raw stream events for a live meeting-summary app. When a long summary is cut off, she looks for the unfinished piece in `incomplete_content` and finds the field unfilled, while a half-written paragraph sits among her saved blocks.

Under Resumable Messages, the Claude API beta (header `resumption-2026-10-08`) for pausing and resuming responses, a stream doesn't fill `incomplete_content`. It flags the unfinished block on its closing event:

```sse
event: content_block_stop
data: {"type": "content_block_stop", "index": 1, "incomplete": true}
```

When `incomplete` is `true`, her parser must leave that block out of the `content` it assembles. The SDK's streaming helpers do this sorting for her: they move an incomplete block from `content` to `incomplete_content`.